A backend developer on a Max plan spent the month in Claude Code on her own machine, chatted with Claude on her phone, and ran a few Cowork tasks in the cloud. Her usage summary doesn't mention the local coding work.

Claude builds the monthly recap from recent chats on all of a user's devices, Claude Code sessions, and Cowork tasks in the cloud. A line on the page says which of these the recap used, for example: "Based on your Claude chats, cloud Claude Code sessions, and cloud Cowork tasks, not sessions or tasks that run only on your computer." Sessions that ran only on her computer are designed to be left out, while her phone chats are included.

The recap appears only with memory on, on Free, Pro, Max, and Ultra plans, not Team or Enterprise.